**Tokenizer change between Claude Sonnet 4.6 and Claude Sonnet 5**

The tokenizer in Claude Sonnet 5 is new, and it turns a given text into approximately 30 percent more tokens. That figure is an approximation, since the exact increase depends on the content and the shape of the workload. One consequence concerns `max_tokens`, the hard limit on total output: values tuned for Claude Sonnet 4.6 might truncate equivalent output on Claude Sonnet 5.